**The ← key, `/background` and `CLAUDE_CODE_OAUTH_TOKEN`**

The ← key and the `/background` command in Claude Code gained a refusal case in version 2.1.337, dated December 4, 2026. Both refused a session when two conditions held together: the session used `CLAUDE_CODE_OAUTH_TOKEN` taken from the user's shell, and the user's saved login belonged to another organization. The release described the refusal for that combination of shell token and saved login.